**Q: One of our developers belongs to two groups with different spend caps, and we also have an org-wide cap on the Claude apps gateway. Which one counts?**

The gateway works out a developer's effective cap separately for each period (daily, weekly, monthly), in this order:

1. A per-user override.
2. The most restrictive of their group caps, or the least restrictive if you set `admin.group_limit_mode: max`.
3. The org default.
4. Unlimited.

If both group caps cover the same period and there's no override for your developer, the tighter group cap applies by default, ahead of the org default. With `admin.group_limit_mode: max`, the looser one applies. A per-user override for that period takes precedence over all of them.